**Three web controls, one place to set them**

Narrowing the sites an agent may visit, keeping long pages from filling its context, and getting search results suited to a location are three separate goals. Claude Managed Agents (beta header `managed-agents-2026-04-01`) handles all of them in the agent's tool configuration. Site access is governed by a domain list on the `web_search` or `web_fetch` entry, while the content cap and the search localization are settings on those entries too. The entries belong in `configs`, the array of per-tool settings inside the agent toolset, whose type is `agent_toolset_20260401`.